**Dispatcher pod restarted on our GKE add-on setup for self-hosted Claude Managed Agents. Are the old nonces persisted somewhere and still valid?**

They are no longer valid. A nonce is the random value that `cma-dispatcher` makes for a single sandbox on the GKE add-on so that the pod's `fetch` container can prove its identity. The dispatcher keeps nonces only in memory, so once it restarts it accepts none that were issued earlier.

Sandboxes that existed before the restart are dealt with by the dispatcher. Before handing work to one, it either gives that sandbox a new nonce or replaces the sandbox.